**Specification: the retry request after an `available_on_other_model` refusal**

*Scope.* These requirements govern a Claude API client that enables Resumable Messages (beta header `resumption-2026-10-08`) and receives a refusal whose `stop_details.resumption.type` is `available_on_other_model`. "Complete blocks" means every content block of the turn that finished, including those in the refused response.

**R1. Deadline and token.** The client sends the retry within 5 minutes and places the value of `stop_details.resumption.token` in the request field `resumption.token`.

**R2. Model.** The `model` field names a model that a fallback credit retry allows. The `fallbacks` field is absent.

**R3. Other fields.** Besides `resumption`, the client may alter the fields that a fallback credit retry may alter, namely those marked "Can change" and those marked "Can be removed, not added".

**R4. Takeover mode.** To have the other model continue the partial work, `messages` ends in all the complete blocks. The response begins with a `fallback` block, and the client merges the response's `content` into the same `assistant` message.

**R5. Restart mode.** If `messages` holds none of the complete blocks, or if no block completed, the other model starts the turn again. Server tools can run a second time. The client discards the earlier blocks and sends `container` the way the turn's first request sent it.

**R6. Message threads.** For a conversation kept on a message thread, the retry carries the full conversation, either in a new create request or in a request without `thread`. This holds in both modes.